The `cocounsel-legal:deep-research` skill, part of the CoCounsel Legal plugin in anthropics/claude-for-legal, describes three situations in which it should be used. The first is when a user specifically requests legal research or Westlaw Deep Research. The second is when a user asks for CoCounsel Legal support. The third is when a question requires explaining, analyzing, or synthesizing U.S. law. Once engaged, the skill is written to run the full research cycle autonomously, in three stages: start, poll, report.